# Test plan: replaying event streams against an async tools client

**Scope.** A client for Claude Managed Agents (beta, header `managed-agents-2026-04-01`) that answers custom tool calls in sessions with async tools, the setting that lets the agent keep working while calls are open. `E1` and `E2` stand for the IDs of call events.

**Precondition.** If calls are served by `EnvironmentWorker` or the session tool runner, upgrade to the latest version before any async tools session is created. Their `max_concurrent_calls` option (`maxConcurrentCalls` in TypeScript, `MaxConcurrentCalls` in Go) is the one to look at for how many calls run at the same time.

| # | Replayed input | Passing behavior |
| --- | --- | --- |
| 1 | `E1`, then `E2`, a `user.message`, and finally the result for `E1` | The result is paired with `E1` through its ID. Pairing by adjacency fails, since unrelated events can sit between a call and its result. |
| 2 | A result for custom call `E1` arrives while the client's tool is still working | The client treats it as written by someone else, because it hasn't sent one. |
| 3 | A result for `E1` arrives after the client sent its own | The client doesn't use the call ID as proof of authorship. It also expects no second result: the calling thread's stream holds one result event per call at most. |
| 4 | A turn in which some of the agent's text has no `agent.message` | The client neither hangs nor fails. That event can't be counted on to carry all of the text. |
| 5 | The stream drops, the agent makes call `E2`, and the client reconnects | The client goes through the earlier events, finds `E2`, and answers it. |

For case 5, also end the stream without an error, which the server can do after several minutes with no event.